**Q: With so many subgroups being tested, surely the clinical-trial-protocol skill in Anthropic's life-sciences repository corrects those results for multiple comparisons?**

It does not. The skill treats subgroup analyses as exploratory and leaves them unadjusted for multiplicity, the problem that arises when multiple subgroups are tested. It handles the resulting risk of false positives through cautious interpretation and through reporting rules. Subgroup analyses are reported in the exploratory analyses section, clearly labeled as exploratory, with their limitations acknowledged. One further rule concerns the interaction test, which checks whether the treatment effect differs between subgroups. If the interaction p < 0.10, the difference is described and its exploratory nature is noted.